# Launch checklist: a Go service using Claude prompt caching on several platforms

This list is for a service written with the Go SDK that sends a shared instruction prefix to Claude and relies on prompt caching, the feature that stores a prefix so that later requests can read it.

**Confirm whose rules apply.** Anthropic's per-model minimum prompt lengths cover four places: the Claude API, Claude Platform on AWS, Claude Models on Google Cloud (Google managed) and Claude in Microsoft Foundry. Claude Platform on AWS and Amazon Bedrock (`bedrock-mantle`) are separate cases. AWS operates Bedrock, and the Bedrock prompt caching documentation gives its minimums, its failure behavior and its usage field names.

**Assert on usage, since no error will arrive.** On the Claude API, a prompt under the model's minimum is processed without caching even if it carries `cache_control`. In Go, read `CacheCreationInputTokens` and `CacheReadInputTokens`, and flag a response in which both are 0. C# uses those same names, Java and PHP use `cacheCreationInputTokens` and `cacheReadInputTokens`, and the API fields are `cache_creation_input_tokens` and `cache_read_input_tokens`.

**Stagger the first burst.** A worker pool that starts all its requests together will not share a new entry, because the entry is usable only once the first response has begun. Let one request go ahead, wait for its response, and then send the others.

**Match the lifetime to the traffic.** Entries last 5 minutes by default. If gaps between bursts are longer, consider the 1-hour duration. The type stays `ephemeral` in both cases, because no other cache type is supported.